Imagine exporting a Claude API key in the morning, then running `ant auth login` in the same shell that afternoon. The new sign-in is not used automatically, by the `ant` command-line tool or by an Anthropic SDK program started there. Both tools pick up sign-in credentials on their own except when one environment variable is set, and both read that variable automatically. The variable is `ANTHROPIC_API_KEY`.